The `tools`, `mcp_servers` and `skills` fields define what an agent in Claude Managed Agents (beta) has to work with. In `tools`, three kinds of tool are combined: pre-built agent tools, MCP tools and custom tools. The `mcp_servers` field lists MCP servers, which provide standardized third-party capabilities. Through `skills`, the agent receives domain-specific context with progressive disclosure.